Platform engineer Samuel has a nightly script that connects to several MCP (Model Context Protocol) servers from their Server Cards, the JSON documents that describe each server's URL and headers. The script retries on every failure, including mistyped addresses that will never work.

The MCP Inspector CLI separates card lookup failures by exit code when `--server-card` is used:

- Exit `1` with code `usage`: neither the URL nor its `/server-card` location has a card. The error lists the URLs that it tried.
- Exit `4` with code `server_card_unavailable`: a network error, a server error, or no answer within `--connect-timeout`.
- Exit `12` with code `fetch_refused`: the destination guard refused the address.

Samuel can branch on the exit code. His script can retry on `4`, and it can report `1` and `12` for a person to review.